Priya runs a three-person marketing shop and splits her week between search rankings, local map listings, paid ads and blog posts for clients. She already keeps that work in SearchAtlas and wonders whether anything lets her run it from Claude.

The SearchAtlas Toolkit is a plugin listed on the Claude marketplace for this kind of work. Its listing describes it as the official SearchAtlas command-line toolkit. It provides workflows for SEO, Google Business Profile (GBP), PPC (pay-per-click advertising), content and AI visibility, and those workflows are powered by the SearchAtlas MCP. To get it, Priya opens the plugin's page at claude.com/marketplace/plugins/searchatlas-toolkit and selects "Add to Claude", which opens in a new tab.